After a model swap from Claude Opus 4.8 to Claude Opus 5, a PHP application may find Claude reasoning on requests that used to get no reasoning, although only the model changed. The cause is a different default. Opus 4.8, like Opus 4.7, skips thinking unless asked, whereas Opus 5 runs adaptive thinking, where Claude chooses when and how much to reason, without being asked. Expressed in the Anthropic PHP SDK, an Opus 5 request lacking `thinking:` equals one that includes this line:

```php
thinking: ['type' => 'adaptive'],
```